Omar is a technical writer preparing an internal guide for engineers who build Model Context Protocol (MCP) servers. Older wiki pages list `-32002` for "the thing you asked for isn't there", while a newer code sample shows `-32602`. He needs one number to print as the standard.

SEP-2164, the MCP proposal created 2026-01-28 and now Final, settles which one. The third step of its migration path calls for the MCP specification to document `-32602` as the canonical resource-not-found error code. That value is JSON-RPC's Invalid Params code. Omar lists `-32602` as the code servers return for a missing resource, and mentions `-32002` only as the earlier recommendation that clients SHOULD still accept during the transition. Because a Final SEP does not reflect later protocol changes, his guide points readers to the current MCP specification and its changelog for authoritative requirements.